The application that a vendor's link opens in the Verification Portal, Anthropic's site for program applications, accepts established organizations that Anthropic can verify from public records. Individual accounts are excluded. Whoever files it signs in with a work email address on the company's domain and must be an Organization Admin twice over: in the company's organization on the Claude API, and in each organization already linked to it in the portal. Anthropic reviews every application, and that review can take several weeks.